Two ideas sit in Yuki's notebook after a month of building an MCP server for a research archive. One changes how clients list the server's tools; the other adds labels to the documents the server exposes as resources. She plans to raise both with the community group that studies tool labels.

Neither fits that group by default. The MCP Tool Annotations Interest Group excludes changes to tool discovery, invocation or lifecycle when they have nothing to do with annotations, so her tool-listing idea is out of scope unless it involves annotations. Resource annotations are related but tracked separately. The exception is resource-level work that directly intersects with tool annotation design, which the group may take up. If Yuki's document labels would shape how hints like `readOnlyHint` on tools are designed, that intersection is worth bringing; otherwise it belongs elsewhere.